A theater box-office agent written in TypeScript relies on the SDK thread helper, which manages Claude API message threads (beta) by sending create and continue requests and adding the `message-threads-2026-08-12` header. Its developer has one error path for all bad replies: show a message and let the helper carry on.

For refusals, that works. The helper doesn't keep a turn with `stop_reason: "refusal"`, and its next turn opens a new thread. Output that fails to match the schema is different. On models later than Claude 5.5, such a response can stop with `schema_enforcement_failed`, and the helper can keep it.

The agent needs a second path. It runs none of that response's tool calls and inspects the helper's params. If they end with the faulty `assistant` message, it removes that message from `messages`, then creates the new thread so that the conversation ends with the agent's last message.